**Customizing /start or saving a new skill**

A plugin skill such as `/start`, the Productivity plugin's morning briefing skill, is a starting point in Claude Cowork. The user can customize it with their own practices and expertise, or save what they've done as a skill of their own. A few minutes of conversation is enough for it to run with the user's standards from then on. One prompt offers both routes:

```
Make what we've done in this task so far into a skill, or edit the /start skill with my feedback.
```